A game studio's C# lore assistant lets Claude retrieve long chapters of world history. A colleague's Python prototype tagged those retrieved chapters for caching just before sending them, and the C# developer is hunting for the equivalent step.

Both versions use the tool runner, a beta helper in the Claude API SDKs that runs tools when Claude calls them and returns each output in a `tool_result` block. The tag in question is `cache_control`, which enables prompt caching on tool results.

The C# SDK does not currently support modifying tool results before they are appended, and adding `cache_control` is one such modification. Its runner constructs the `tool_result` block internally and provides no hook to alter it. The Python and TypeScript runners do expose the result for editing, so this part of the prototype has no direct C# counterpart.